In a travel-planning chat app, users often fire off three messages in a row, and the team wants to show a small "waiting" marker beside those the agent has not yet dealt with. They had started tracking this with their own timers. Claude Managed Agents (beta) already records it: every event in a session's history has a `processed_at` timestamp, set when the event finishes processing. On an event the app sends, such as a `user.message`, the field is empty while the event is still queued behind earlier events.

The spelling depends on the SDK language. The field is `processedAt` in Java and PHP, and `ProcessedAt` in C# and Go. The empty value is `null`, which appears as `None` in Python and Rust, `nil` in Ruby, `Optional.empty()` in Java and `time.Time{}` in Go. The app can show its marker while a message's timestamp is empty and clear it once the value is set.